**Contents of a test plan in the Engineering plugin**

Example test cases, coverage targets, a test type assigned to each area and a statement of what to test are the four elements Anthropic's Engineering plugin asks for in a test plan. Alongside the plan, Claude is directed to point out where existing coverage has gaps. The instructions that specify this deliverable come from the testing-strategy skill, published in Anthropic's GitHub repository anthropics/knowledge-work-plugins.